`wheelScrollAccelerationEnabled` is a Claude Code setting introduced in version 2.1.174 for disabling mouse-wheel scroll acceleration in fullscreen mode. That release also extended the Account & usage dialog in VS Code, opened with `/usage`, by adding usage attribution. The attribution shows cache misses, long context, subagents, and breakdowns per skill, agent, plugin and MCP, covering either the last 24h or the last 7d.